**File format and scheduled agents in claude-for-legal**

Anthropic's claude-for-legal repository has no build step, since everything in it is markdown and JSON. Its scheduled agents follow the same pattern: each is a markdown file with a cron-style schedule, stored in the plugin's agents directory.

```
<plugin>/agents/
```

Teams can add their own scheduled agents there for the watchers they need.